**Version, beta and workspace values when creating a Skill**

A request that creates a Skill on the Claude API can carry a version string, a list of beta values and a workspace ID, all of them as HTTP headers. The version string goes in `anthropic-version`, the array of AnthropicBeta values goes in `anthropic-beta`, and the workspace ID string goes in `anthropic-workspace-id`. All three are marked optional for Create Skill, the beta endpoint at `POST /v1/skills`.